**Migrated chats become organization data**

As Primary Owner of her architecture firm's Claude Team organization, Rosa is preparing a data export. Three employees recently moved their personal Claude accounts in, and one has asked whether his conversations from before the move count as the firm's data now.

They do. After a personal Claude account migrates to a Team or Enterprise organization, the organization can access what moved, old conversations included, the same way it can access the rest of its data. The Primary Owner, for example, can export it. Any data retention policy that the organization has set applies to the moved data too.

Rosa can pass this on to colleagues who haven't moved yet, along with two related points: they can't pick which chats move, and the move can't be reversed once they click "Move now."